While tidying the model names in an application's configuration, a developer may come across the terms alias and pinned snapshot next to plain IDs such as `global.anthropic.claude-opus-5`, the ID of Claude Opus 5 on Amazon Bedrock (bedrock-runtime). A list of IDs alone does not say how these three concepts work. Claude Platform explains them at https://platform.claude.com/docs/en/about-claude/models/model-ids-and-versions, on the page named "Model IDs and versioning".